`/voice` and `/list-agents` are Claude Code commands that each carry a condition. `/voice` requires a claude.ai account. `/list-agents`, which also goes by the alias `/peers`, is available only in sessions where cross-session messaging is enabled. Both are exceptions within a feature, commands, that otherwise works on every Claude Code provider.